A workspace limit of type `input_tokens_per_minute` or `input_tokens_per_minute_cache_aware`, set with the Claude API's Set Workspace Rate Limits endpoint, applies alongside the organization's limit and does not replace it. The `input_tokens_per_minute` type carries a risk: cache reads count toward it. As a result, it can reject requests that read mostly from the cache at a time when the organization's limit still has room.